The Supersei CRM connector ties Claude's access to the role of the person using it, according to its Claude marketplace listing. Claude signs in to the Supersei sales CRM with the user's Supersei email and inherits that user's role. The listing gives three levels: an agent sees their own leads, a manager sees their team, and an admin sees the organisation.